**A feature to leave out of Claude for Government rollout plans**

IT administrators who install the Claude Code command-line tool on agency devices and point it at Claude for Government, where it is in early access, should tell users which features they won't have. Besides the features tied to a claude.ai account, one more is absent for users who sign in through the **Cloud gateway** screen: fast mode cannot be used with Claude for Government.